The `/legal-clinic:draft` skill in Anthropic's claude-for-legal repository, which produces first drafts for law school clinics, defines three kinds of flags that sit inline in the document:

- `[FACT NEEDED: ...]` marks a fact the document needs and the case notes don't have.
- `[VERIFY: ...]` marks a legal or factual assertion that needs checking before filing.
- `[UNCERTAIN: ...]` marks a point where the skill is genuinely unsure and says so rather than guessing.